**Anthropic signed off on our ZDR eligibility criteria in writing. What do I record, and which type do I set when marking customers?**

Apply the approved criteria to each end customer (each of your own customers), and record three things: the criteria, the date and the result. When you mark the end customers who meet the criteria as eligible for zero data retention (ZDR), set the type to `policy`.

Customers who don't meet your criteria need one more step: check them against Anthropic's eligibility list too. A platform without written approval of its criteria doesn't use this route and gets the eligibility list instead. A direct agreement with your company is required either way.